Buried in a sheet-music cataloging service is a helper that measures each outgoing Claude request and splits anything over 32 MB into several calls. A second copy of the check guards the token-counting step that runs beforehand. A 60 MB batch of scanned scores therefore goes out in pieces, and the results are stitched back together.

On the first-party Claude API, that threshold is out of date. On October 28, 2026, the maximum request size rose from 32 MB to 128 MB for both the Messages API and the Token Counting API. A 60 MB request now fits under the size limit at both steps.

The developer can raise both checks to 128 MB and keep the splitter for anything larger. The increase was announced for the first-party Claude API, so traffic sent through another platform shouldn't be assumed to share it.